The same custom tool schema can be valid on one Claude API request and invalid on another, depending on who is allowed to call the tool. If the `input_schema` loops back on itself through `$ref`, it works while Claude calls the tool directly. It cannot be used with programmatic tool calling, the feature that lets Claude's code call tools from a code execution container (tool version `code_execution_20260120` or later). Once a code execution version appears in that tool's `allowed_callers`, the API answers with a `400 invalid_request_error`, and the message includes `Circular $ref detected`.